**Q: Everything in my Zoom App worked on my laptop, then I deployed it and it broke. What should I check first?**

For a Zoom App that works locally and fails after deployment, the diagnostic workflow in the Zoom plugin's Zoom Apps SDK troubleshooting guide (from Anthropic's knowledge-work-plugins repository) asks three questions.

First, was the domain allowlist updated? It is set in the Zoom Marketplace under Feature > Add Allow List, and a domain missing from it produces a blank panel.

Second, is HTTPS configured?

Third, do your cookies use SameSite=None and Secure=true? With the wrong cookie settings, cookies don't persist, and the guide's fix in code is `sameSite: 'none', secure: true`.